**Two routes for memory in a Claude Enterprise migration**

Memory from Claude Desktop on a cloud provider can arrive in Claude Enterprise verbatim on the same computer, or reworded by Claude in the user's Claude account, and these are independent mechanisms. The verbatim route is the automatic copy, which needs Anthropic to enable memory migration for the organization and runs without user review. The reworded route is a step the user takes under **Settings > Privacy > Import**, using the **Add to memory** option.